Distribution analysis calls for a pie chart, a component breakdown for a stacked area chart, and volume or quantity over time for an area chart. Several metrics compared together go in a multi-bar chart, one metric compared goes in a bar chart, and time series data or trends go in a line chart. These are the six chart types that Claude can produce, depending on the context and the data, in Anthropic's Claude Financial Data Analyst quickstart, an app powered by Claude Haiku 4.5 and Claude Sonnet 5.5.